**New to Claude Code here. Where do I actually put the `ENABLE_TOOL_SEARCH` setting?**

You have two places. `ENABLE_TOOL_SEARCH` is an environment variable that controls tool search, Claude Code's on-demand loading of MCP tool definitions, so you can put it in front of the launch command:

```bash
# 5% threshold
ENABLE_TOOL_SEARCH=auto:5 claude

# No tool search at all
ENABLE_TOOL_SEARCH=false claude
```

With the first command, tools that would be deferred load upfront while their definitions stay under 5% of the context window, and tool search turns on at 5% or more. The second disables tool search entirely, so every MCP tool loads upfront. The other option is to add the value to the `env` field of your settings.json.